# Design note: what developers will see in Claude Code once gateway spend caps are on

**Context.** We route Claude Code through a Claude apps gateway and are enabling spend limits, which cap each developer's spend by day, week, or month. This note records the signals developers get and the Claude Code versions each one depends on.

**Approaching a cap.** Claude Code issues a warning when utilization passes 75% and a second one past 95%. For a developer with several caps, such as a daily and a monthly one, the measure is whichever cap is most consumed. Both the developer's machine and the gateway server need v2.1.225 or later.

**Checking at any time.** The `/usage` command shows a **Spend limit** bar with the share of the cap used and when it resets. Developers with a status line script can read `rate_limits.spend_limit` from the script's input. Here the minimums differ: v2.1.251 or later locally, and v2.1.225 or later on the server.

**Being blocked.** When the gateway rejects a request, Claude Code displays the gateway's `429` message, and any text we put in `admin.blocked_message` is part of it. We will use that setting to say where to ask for more:

```text
spend limit reached · resets Dec 1 · request an increase at https://go.example.com/claude-limits
```

This wording with a date is what a gateway server on v2.1.319 or later sends for a cap above `"0"`.

**Having no cap.** Because our gateway has an `admin:` block, uncapped developers can still follow their estimated spend under **Spend (UTC)** in `/usage`, for example "$13.06 today · $80.76 this week · $272.06 this month". That display takes v2.1.319 or later on the machine and on the server.

**Decision.** Standardize on v2.1.319 or later on both sides, which meets every minimum above.